AWS prices can change, so a cost comparison between a current cloud provider and Amazon Web Services reflects published prices that may later differ. That caveat appears on the claude.com listing of a plugin that estimates and compares AWS services and pricing: the figures rest on currently published pricing, which may vary over time. The plugin carrying this warning is Migration to AWS (migration-to-aws).